**Q: What did the workbook actually contain in Claude Academy's financial modeling example? One big tab?**

Claude produced a multi-sheet Excel model, formatted to match the firm's investment committee (IC) template, with five parts:

- **Executive Summary:** deal parameters, three-scenario returns, investment thesis and risk overview.
- **Financial Model:** 5-year projections.
- **Scenario Analysis:** three scenarios varying growth, margin and exit multiple, plus an internal rate of return (IRR) sensitivity table across 25 combinations.
- **Risk Assessment:** seven risks, each with likelihood, impact and mitigation approach.
- **Comps & Valuation:** public healthcare SaaS companies' multiples compared with the entry multiple of the target, MediTech Solutions.